An insurance broker's engineering group buys its cloud services through Azure and wants the bill for a new claims summarizer to arrive there too. The summarizer must read PDF claim packets, call internal tools, and reuse a long set of instructions across requests.

Claude in Microsoft Foundry fits this setup. Launched on November 18, 2025, it brings Claude models to Azure customers with Azure billing and OAuth authentication. It gives access to the full Messages API, including extended thinking, prompt caching with both 5-minute and 1-hour durations, PDF support, the Files API, Agent Skills, and tool use. For the claims summarizer, PDF support covers the packets, tool use covers the internal calls, and prompt caching is the feature to look at for the repeated instructions. The group authenticates with OAuth and pays through Azure.